Keeping a tool call open for further results takes one specific marker on the Claude Messages API. With async tools, each `tool_result` block outside batch processing can report the state of its call: still going, ended, or ended with an error. Only the first state leaves room for later results. The field is `status`, and its values for those states are `running`, `completed` and `failed`.